A reviewer checking the redirect in a Sign in with Claude integration (beta, Claude Platform) can look for eight keys and confirm that the PKCE code verifier is absent. In Python, the dictionary passed to `urlencode` reads:

```python
{
    "response_type": "code",
    "client_id": CLIENT_ID,
    "redirect_uri": REDIRECT_URI,
    "scope": "openid email",
    "state": state,
    "nonce": nonce,
    "code_challenge": code_challenge,
    "code_challenge_method": "S256",
}
```

Encoded, it becomes the query string of the authorization URL at `https://auth.claude.com/oauth/authorize`.